Hoping for a one-line saving, a developer of an airport gate announcement writer added a single top-level field to each Claude Messages API request and saw only cache writes. That field enables automatic caching, a form of prompt caching that places the breakpoint on the last cacheable block. In this app the last block holds a timestamp plus the gate agent's message, so it changes on every request and never produces a cache hit. An explicit `cache_control` breakpoint on the last static block fits this structure instead. In the Python SDK:

```python
response = client.messages.create(
    model="claude-opus-5-6",
    max_tokens=1024,
    system=[{
        "type": "text",
        "text": announcement_rules,
        "cache_control": {"type": "ephemeral"},
    }],
    messages=[{"role": "user", "content": f"{timestamp}\n{agent_message}"}],
)
```

The top-level `cache_control` is gone, and the entry now covers only the fixed rules. Automatic caching is best for multi-turn conversations with growing history.